For Claude to point at a specific link or button without pixel positions, your application labels the elements that it reports from `read_page` and `find`, as in `link "Getting started" [ref_2]`. The application remembers which node each label stands for, using an accessibility-node ID, a stored selector or something equivalent. When a label comes back, either in a ref target or in `read_page`'s `ref` parameter for a subtree read, the application resolves it to that node. These labels are the element references of the Claude API's browser use tool, `browser_toolset_20260801`.

```json
{ "target": { "type": "ref", "ref": "ref_2" } }
```